A paused Claude turn does not have to be resumed by hand when the application uses `client.beta.messages.toolRunner` (beta) on version 0.121.0 or later of the TypeScript SDK, `@anthropic-ai/sdk`. The runner continues such turns, which carry `stop_reason` `pause_turn`. A guard that accepted only `tool_use` on tool-call turns would stop them by mistake, so it needs to accept both values.

```typescript
const message = await messageStream.finalMessage();
const canContinue =
  message.stop_reason === "tool_use" || message.stop_reason === "pause_turn";
```